**Browser clients and tool-use hints on a remote MCP server**

When browser clients will connect to a remote MCP server, the server should have CORS headers set. When its tools need hints about how to use them, those hints go in the `instructions` field, as in this FastMCP (Python) example:

```python
mcp = FastMCP(
    name="my-service",
    instructions="Prefer search_items before calling get_item directly — IDs aren't guessable.",
)
```

Each recommendation applies only under its own condition. Both are entries in the deployment checklist of `remote-http-scaffold.md`, from the `build-mcp-server` skill in Anthropic's `mcp-server-dev` plugin.